**Worked example: from spend totals to a summary for executives**

Suppose a marketing analyst has added Attribution PPC & Organic - Automations.app, a plugin of read-only skills from the Claude marketplace, to Claude. The analyst faces three jobs in turn, and each one is the primary task for a different skill in the plugin's listing. The order is this analyst's own choice.

*Job one: blended acquisition economics.* The analyst needs a single figure for paid spend to set beside business results. The fitting skill is `attribution-channel-economics`. It calculates the total of deduplicated paid spend, and it does so in the currency and window used for the verified first-party outcomes. If those outcomes cover one month in one currency, the spend total covers that month in that currency.

*Job two: investment recommendations.* Next comes the question of what to invest in paid and organic channels. Here the analyst turns to `attribution-budget-decisions`, which translates observed performance into a bounded plan. Within that plan, averages that were actually observed are kept apart from incremental projections, which are estimates of additional results.

*Job three: the executive summary.* For the write-up, `attribution-executive-readout` is the listed skill. The summary opens by describing what changed in business outcomes that were independently deduplicated. Source-attributed credit appears separately from that opening account.